# Worked example: Claude Code in iTerm2, with tmux

A developer on macOS uses the Claude Code CLI in iTerm2, usually inside a tmux session, and has three complaints.

**Shift+Enter works in a plain iTerm2 window but not in tmux.** iTerm2 is one of the terminals where Shift+Enter inserts a newline with no setup, alongside Ghostty, Kitty, WezTerm, Warp, and Windows Terminal 1.25 or later. Inside tmux, Shift+Enter also requires tmux configuration, so that is where she makes the fix.

**Option+P does not switch models, and Option+Enter does not add a newline.** Both are Claude Code shortcuts, but most macOS terminals don't send Option as a modifier until told to. In iTerm2 she opens Settings → Profiles → Keys → General and sets both Left Option key and Right Option key to "Esc+".

**The `/copy` command needs to reach the system clipboard.** She runs `/terminal-setup`, which recognizes iTerm2 even from inside tmux. It enables "Applications in terminal may access clipboard" under Settings → General → Selection, which lets `/copy` write to the clipboard. She then restarts iTerm2, because the change takes effect only after a restart.

She later wants the Option shortcuts in other terminals on the same Mac. For VS Code's terminal, the equivalent is one entry in the VS Code settings:

```json
{
  "terminal.integrated.macOptionIsMeta": true
}
```

For Ghostty, Kitty, or another terminal, she looks in that terminal's configuration file for an Option-as-Alt or Option-as-Meta setting.